**A tunnel route for the authorization server**

A tunnel route for the authorization server carries the OAuth token exchange through a Claude Enterprise MCP tunnel. It is the first step in fixing a connector that never connects even though members complete sign-in in their browsers. That symptom usually comes from a token endpoint that Claude has no way to reach, and routing the authorization server through the tunnel gives Claude a path to it. After the route and the related endpoint settings are in place, members have to connect the connector again.